**Trailing slashes and token audience after an MCP deployment**

A token's `aud` must include a trailing slash when a TypeScript Model Context Protocol (MCP) server builds its address with `new URL()` from a URL that has no path, because `new URL()` adds the slash. The detail matters because one value serves as both the expected token audience and the `resource` in the server's Protected Resource Metadata. That value is the server URL, and outside localhost it has to be precisely the `https` URL that clients use to connect.